**If someone opens my MCP App twice in one Claude conversation, a tool call updates both copies, right?**

No. A single conversation can contain two views of the same app, where a view is one rendered instance of your app's UI in Claude, but any one call from Claude arrives at only one of them.

Design your app tools, the tools registered in the view's script, with that in mind: each should change the state of its own view and nothing else. In a shopping list app, an `add_item` tool appends the item to the list in the view where it runs, and a description such as "Add an item to the shopping list that is open in this view." states that scope.